A tool's permission policy still applies when the tool is called by an agent that a workflow defined during a Claude Managed Agents (beta) workflow run, the execution of an agent-written program. MCP servers are likewise used with the credentials the session resolves. Such an agent has no tools, MCP servers, or skills beyond those of the session agent, the agent the session runs. It receives all of them, but avoid depending on that, because the API guarantees only a subset. These rules describe the inline agent, shown on a thread with `type` `inline`.